Lena, a research assistant at a museum, has created a Claude model object and an embedding model object in her Python notebook. She is about to build two indices over exhibit catalogs and wants one spot in which to declare the models and the size of the text pieces.

LlamaIndex's `Settings` object serves that purpose in the Claude Cookbook notebook "RouterQuery engine" (March 1, 2024), which assigns three values: the LLM (Claude Opus 5.5), the embedding model and a chunk size of 512.

```python
from llama_index.core import Settings
from llama_index.embeddings.huggingface import HuggingFaceEmbedding
from llama_index.llms.anthropic import Anthropic

llm = Anthropic(model="claude-opus-5-5")
embed_model = HuggingFaceEmbedding(model_name="BAAI/bge-base-en-v1.5")

Settings.llm = llm
Settings.embed_model = embed_model
Settings.chunk_size = 512
```

The notebook makes these assignments first, and its later calls such as `VectorStoreIndex.from_documents(documents)` pass no model arguments.